"Should a broken conversation stop, or carry on?" The two engineers behind a restaurant shift-scheduling bot on Claude Fable 5.1 disagree. One wants any request with altered history rejected outright. The other wants managers to get their schedule regardless.

The Claude API offers both. Its prefix check passes a thinking block (the model's reasoning in an assistant turn) only while the system prompt, the tool list, and all earlier messages are unchanged. The setting `thinking.block_binding.prefix_mismatch_behavior` decides the fate of a block that fails:

- `"error"`: the API rejects the request with a 400 error.
- `"drop_block"`: the API drops the invalid blocks.

The first engineer would pick `"error"` and the second `"drop_block"`. Either value requires the `thinking-binding-controls-2026-08-01` beta header on the request.